Resumable Messages on Claude Models on Google Cloud (Google managed) is in beta and comes with two gaps in availability. The first concerns Google Cloud batch prediction jobs: a request in such a job is not given a resumption token, the value used to continue a stopped turn, and it can't send one either. The second concerns message threads, which this platform doesn't offer. The absence of threads isn't tied to resumption, since they are unavailable whether or not a request enables Resumable Messages.